The last step of a real-estate research agent is a written summary for the buyer. During earlier steps, Claude searches listings and tax records, but at the end the developer wants prose only, with no further lookups. The agent runs on Claude Opus 5.5, where an earlier attempt to force a tool call had failed, so the developer is wary of touching the setting again.

The Claude API's `tool_choice` parameter handles this. For the final request, set it to:

```json
{"type": "none"}
```

With `none`, Claude cannot use tools. The earlier failure does not carry over. Claude Opus 5.5 is among the models that return a 400 for forced tool use, meaning `{"type": "any"}` and `{"type": "tool", "name": "..."}`. That restriction leaves `auto` and `none` unaffected, so the agent can research under `{"type": "auto"}`, where Claude decides, and summarize under `none`.